A compliance officer who uses Kpler every day is asked by the chartering team whether a ship they are considering carries any risk flags. He would like to raise the question with Claude instead of assembling an API request.

The Kpler MCP connector, a plugin in the Claude marketplace, lists compliance risk among the areas it covers and names compliance officers among the people it was built for. Two tools serve this area:

```
kpler_get_compliance_screening
kpler_get_vessel_risks
```

One is for compliance screening and the other for vessel risks. He asks Claude about the ship in plain English, and the connector's access stays read-only: it cannot modify any data in Kpler's systems.